**We're building a little admin screen and want it to show just the skills our team made, without Anthropic's. Do we have to filter those out in our own code?**

You don't have to, because the Claude API can filter them for you. The beta List Skills endpoint, `GET /v1/skills`, has an optional `source` query parameter with two values. Setting it to `"custom"` returns only user-created skills, which suits your screen. Setting it to `"anthropic"` does the opposite and returns only skills that Anthropic created.

```bash
curl "https://api.anthropic.com/v1/skills?source=custom" \
    -H 'anthropic-version: 2026-10-21' \
    -H "Authorization: Bearer $ANTHROPIC_API_KEY"
```

Filtered results are still paginated, with 20 per page unless you change `limit`.